**Checking twelve hundred tutorials in stages**

The tutorials on a programming education site have drifted out of date, and one engineer has patched together a shell script to cope. It starts dozens of separate Claude calls, waits for them, gathers the notes, then starts a second round to rewrite the flagged lessons. The script breaks often.

Work shaped like this, which fans out across many pieces or calls for a team of agents, is what dynamic workflows in Claude Managed Agents are for. In a dynamic workflow, many agents work through the job's pieces in phases, so reviewing and rewriting can be successive phases.

Two cautions apply. Managed Agents is in beta. Every agent in a run also uses tokens, so the session needs a budget. The budget's amount is given in cents: "500" means $5.